**Moving a stalled nightly job to pay-by-Console**

An indie game developer runs Claude Code in a nightly CI job and in his terminal. His claude.ai login has expired, and he wants the usage billed to his Claude Console account instead.

Switching Claude Code to Console billing takes one environment variable, set in the terminal or CI job, followed by a restart of Claude Code there. He can supply a Console key:

```bash
export ANTHROPIC_API_KEY="your-console-key"
```

Or he can name a signed-in Anthropic profile, which is a named credential configuration file:

```bash
export ANTHROPIC_PROFILE=default
```

The profile route has an exception: if `/login` saved an API key earlier, Claude Code uses that key instead of the profile named in `ANTHROPIC_PROFILE`. A continued conversation sends its earlier messages to his Console organization. Users on a Team or Enterprise plan should ask their administrator before switching, because credentials may be restricted.